Lena is on call for a ticketing site this Friday, but her sister is getting married that evening. A teammate has agreed to cover a few hours, and the regular rotation should stay as it is.

PagerDuty handles this with a schedule override. The pagerduty-api skill in Anthropic's claude-tag-plugins repository documents `GET/POST /schedules/{id}/overrides`. Lena posts a start, an end and the covering user:

```json
{"overrides":[{"start":"<start>","end":"<end>","user":{"id":"<teammate id>","type":"user_reference"}}]}
```

To confirm that it was saved, she lists overrides with a GET on the same path. That request requires `since` and `until`, and it also accepts `editable` and `overflow`. If her plans change and she can work after all, `DELETE /schedules/{id}/overrides/{oid}` removes the override, with `{oid}` being the override's ID.